A tenant usage key in Claude for Government (beta; it reads usage and estimated cost across organizations through the Analytics API) can be rotated or revoked. Rotating replaces the key, and revoking stops it. A separate control is the tenant's **Tenant usage keys** setting: when it is turned off for the tenant, requests made with these keys are refused, but the keys themselves are not revoked.